**Wait for the blocker, or end it?**

During a Kubernetes upgrade of self-hosted Claude Managed Agents, someone else's open transaction can keep the schema change from proceeding. Patience is the preferred remedy, since terminating the transaction with `SELECT pg_terminate_backend(<pid>);` throws away whatever it hasn't committed. Either way, `helm upgrade` gets rerun only once the migration's Job has finished or failed. You can tell that you're in this situation when the migration log keeps printing `a migration still waits for {lock}` or `the database ended a migration's wait for {lock}`.